**Pairing session: two developers talk through a Claude Tag credential call**

Mara and Devin, who work in a Claude Enterprise organization, are using the beta Claude Tag API (available only to such organizations) to give Claude access to a CRM. Mara has this Python SDK script open:

```python
from pathlib import Path

import anthropic

client = anthropic.Anthropic()

credential = client.beta.organization.claude_tag.bundles.credentials.create(
    "capp_011CZkZjLP1cWxj5EtMmdgbq",
    display_name="Customer records",
    allowed_hosts=["crm.example.com"],
    auth={
        "type": "oauth2_jwt_bearer",
        "private_key": Path("private-key.pem").read_text(),
        "token_endpoint": "https://login.example.com/oauth2/token",
        "issuer": "crm-client",
        "audience": "https://login.example.com",
    },
)

print(credential.id)
```

**Devin:** What's the bare string at the top?

**Mara:** The ID of the Bundle that will hold the credential. It's the first positional argument. The new credential's own ID comes back as `credential.id`.

**Devin:** I don't see an access token anywhere.

**Mara:** Claude Tag obtains it. It signs a JWT using RS256, exchanges that per RFC 7523, and sets the token in the `Authorization` header. We supply the key, which must be an unencrypted RSA private key in PEM form.

**Devin:** Shouldn't `login.example.com` be in `allowed_hosts`?

**Mara:** It isn't needed. The exchange request comes from Claude Tag, not from Claude.

**Devin:** Could I append `?tenant=7` to the endpoint?

**Mara:** No. `token_endpoint` must be HTTPS, and it can't include a query, a fragment, a username, or an IP address.

**Devin:** We never set `path_prefixes`.

**Mara:** Then every path on the host gets the credential. An empty list behaves the same way, and JSON `null` is stored as an empty list.